**Blocks before the last `fallback` block**

The last `fallback` block, the final handover marker in a server-side fallback turn (Claude API, beta), decides which earlier blocks go back on the next request after a mid-stream refusal. For blocks ahead of it:

- `tool_use`: omit it, and send no `tool_result` for it.
- `thinking`, `redacted_thinking`, `connector_text`: omit them.
- `server_tool_use`: keep it together with its result, and omit it only when it has no result.